Peaks merged across replicates are found in `consensus_peaks.bed` under `macs2/narrowPeak/consensus/`, one level below the BED-format MACS2 peak calls named `*.narrowPeak` in `macs2/narrowPeak/`. For viewing coverage in a genome browser, the files to load are the `*.bigWig` tracks in `bwa/mergedLibrary/bigwig/`. Analysis-ready alignments, already filtered and deduplicated, sit in `bwa/mergedLibrary/` as `*.mLb.mkD.sorted.bam`. The bio-research plugin (anthropics/knowledge-work-plugins) names these as the key outputs in the results folder of nf-core/atacseq 2.1.2.